**Q: I came across something called Dealpuffin while browsing plugins for Claude. What is it?**

Dealpuffin is a plugin in the Claude marketplace, and its listing describes it as a "Saas coupon marketplace for early adopters". SaaS stands for software as a service, so the coupons in question are promo codes for software products. The listing names two kinds of use. Dealpuffin helps Claude find and claim real SaaS promo codes, and it helps founders list their products and publish deals. Both uses run through the Dealpuffin skill and a remote MCP (Model Context Protocol) server. The marketplace page offers an "Add to Claude" link for the plugin.